**Q: New to Foundry here. Someone asked which "hosting option" we picked for Claude. What are the choices, and where is that set?**

Microsoft Foundry offers Claude models in two hosting options: Hosted on Azure and Hosted on Anthropic. You choose one when you configure the model deployment in Microsoft Foundry, so look at that deployment to find your answer. The choice matters when Claude Desktop on third-party (3P) mode uses Foundry as its inference provider, because it decides where inference runs.

Hosted on Azure runs inference in an Anthropic-operated service on Azure infrastructure. Hosted on Anthropic sends prompts and completions to Anthropic's own infrastructure. In both, Anthropic operates the models and handles conversation data as an independent processor for Microsoft.